A team that wants to run Claude Managed Agents on its own server starts by contacting its Anthropic account team, which handles access requests. One exception saves that step for individuals: a member of a Claude Console organization that has already been given access signs in and switches over to that organization. The product being requested is called self-hosted Claude Managed Agents.